An interrupted large run can be picked up again: given its run ID, it resumes within the same session, and the finished agents are replayed from the journal. This holds for Anthropic's Code Modernization plugin when the Claude Code build includes the Workflow tool. For business-rule extraction, the work is sharded by module and the user is asked before a big run begins, which is how the `extract-rules` step behaves.